"Tool-agnostic" is the term that the marketing plugin's CONNECTORS.md, in Anthropic's repository anthropics/knowledge-work-plugins, applies to plugins. It means that plugins describe workflows in terms of categories rather than specific products. Design, SEO and email marketing are the examples of categories that the file gives. In plugin files a category appears as a placeholder with two tildes, such as `~~design`, standing for whatever tool the user connects in that category.